**Q: Claude computer use clicked a totally different button than the one I wanted. Coordinate scaling bug?**

Probably not. A scaling mistake typically shows up as clicks shifted consistently one way. When Claude's computer use tool picks the wrong element altogether, the likelier explanation is that your instruction was ambiguous, or that lookalike elements sit near the one you meant.

Two prompt changes help. Describe the target by position and appearance: "the blue Submit button in the bottom-right" identifies one control, where "click submit" might match several. Then split the interaction into smaller steps, so that each instruction covers less of the task.